Pod readiness in a Helm install of a Claude Enterprise MCP tunnel has a specific meaning: a Ready pod is connected to Anthropic. That makes it the signal to watch after you point `tunnel.connectTokenSecret`, the value naming the Secret that holds the connect token, at a new Secret. Should the new pods not become Ready, keep the old connect token, put the old Secret name back in the value, and apply that change.